**Q: Can I deal with Claude refusals myself, without the built-in fallback features?**

Yes. With the Claude API, your own code can detect the refusal, send the request to a second model, and then keep the conversation on that second model.

Set `model` to the second model's ID on your platform. A retry without a fallback credit token can go to any model, while a retry that redeems fallback credit needs a permitted fallback of the model you requested, such as `claude-opus-4-8` for Claude Opus 5. The second model validates the retry like any request, so check model-dependent fields: Claude Haiku 5.5 accepts forced tool use, for instance, and Claude Sonnet 5.5 rejects it. Once the second model replies, send it the later turns too.